**Progress updates and `text` blocks before a Claude tool call**

A progress update is a remark that some Claude models deliver inside a `thinking` block before calling a tool. It is one of two forms that such a remark can take in a Claude API response, and the other is a `text` block. Because the progress update form occurs only on some models, code that handles thinking with tool use across models should allow for either block type ahead of the `tool_use` block.